**Two ways to combine skills with MCP servers: a comparison**

An MCP (Model Context Protocol) server gives an agent tools and data, and a skill teaches it how to use them. In its April 22, 2026 post "Building agents that reach production systems with MCP," Anthropic names two general patterns for pairing them: bundling both as a plugin, and distributing skills from an MCP server.

| | Bundle as a plugin | Distribute from an MCP server |
|---|---|---|
| What is shipped | A plugin for Claude can hold skills, MCP servers, hooks, LSP servers and specialized subagents. | A provider publishes a skill alongside its own MCP server. |
| Benefit, per Anthropic | It is the best way to unify multiple context providers with minimal friction. | The agent receives the raw capabilities and an opinionated playbook for using them well. |
| Example | Anthropic's data plugin for Cowork has 10 skills and 8 MCP servers. | Canva, Notion, Sentry and others listed a skill next to their connector in Anthropic's web directory. |

The plugin pattern draws several services into one easily consumable distribution method. The servers in the data plugin, for instance, cover apps like Snowflake, Databricks, BigQuery and Hex.

The second pattern centers on one provider's system, and Anthropic called it increasingly common. At the date of the post, the named providers did this in Claude. Work to make the pairing portable across every client was still in progress: the MCP community was actively building an extension for delivering skills directly from servers. With it, a client would inherit the relevant expertise automatically, versioned with the API that the expertise depends on. Anthropic expected broad adoption as the extension stabilizes.